**Claude made me a finance dashboard last month and I love how it looks. Now I have December invoices. How do I add them without losing the layout?**

Upload two things together: the existing dashboard file and your new invoice records. With both in hand, Claude adds the latest data and preserves the formatting and features the dashboard already has. Your message can be brief, for example: "Attached are last month's dashboard and my December invoices. Please add the new data and bring the monthly totals up to date." Be sure to include the dashboard file itself and not only the new invoices, since that is the file Claude updates.